# Securing MCP servers in Claude Code plugins: local processes and network connections

A Claude Code plugin can connect to Model Context Protocol (MCP) servers of four types: stdio, SSE, HTTP and WebSocket. The plugin-dev toolkit in the GitHub repository anthropics/claude-plugins-official includes a skill called mcp-integration, and that skill's reference document "MCP Server Types: Deep Dive" sorts its security considerations into three areas: stdio security, network security and token management. The first two areas follow the way a server is reached.

## Stdio security

A stdio server is a local program. Claude Code spawns it as a child process from the `command` and `args` in its configuration, exchanges JSON-RPC messages with it over stdin and stdout, and keeps it running for the whole session. For these servers the reference makes four recommendations. Developers should validate command paths, and they should not execute commands that a user provides. They should also limit access to environment variables and restrict access to the file system.

## Network security

SSE, HTTP and WebSocket servers are reached through a `url`. Here the reference tells developers to always use HTTPS or WSS, where WSS is the secure form of WebSocket. SSL certificates must be validated, and certificate verification must not be skipped. The fourth rule in this area is to use secure token storage.

## Token management

The third area deals with the credentials themselves, such as the bearer tokens that HTTP and WebSocket configurations send in an `Authorization` header. It stands beside the stdio and network areas as a separate list in the same reference.